**Decision guide: does the Juicebox plugin fit the task in Claude?**

Someone who uses Juicebox to find candidates, an activity called sourcing, can check a planned task against what the Juicebox plugin's listing in the Claude marketplace on claude.com says it does. The plugin lets users start sourcing agents and draw candidate and usage insights from Juicebox while working inside Claude.

*Is the task a question about existing sourcing work?* The listing names three subjects that users can ask about once Juicebox is connected to Claude: usage, projects and outreach. It describes this as a way to "explore your sourcing insights."

*Is the task to find candidates for a role?* Juicebox Agents cover this case, by the listing's account. A user who has a job description in hand can launch a Juicebox agent directly from it, which puts the agent to work finding candidates.

*Does the task depend on a particular tool being present?* The plugin lists 12 tools, which can be sorted by the words in their names:

- Names that mention agents or sourcing: `create_agent`, `manage_agent`, `get_agent_schema`, `start_sourcing`
- Names that mention candidates, shortlists or projects: `get_candidate_details`, `search_shortlist`, `get_project`
- Names that mention data or a general schema: `get_data`, `get_schema`
- The remaining three: `ping`, `resolve`, `whoami`

This sorting is only a reading aid, since the marketplace entry itself presents the tools as one alphabetical list without descriptions. When the task matches one of the uses above, the entry's "Add to Claude" link is the starting point, and it opens in a new tab.